A second-year graduate student has a three-year plan but no fixed moment for asking whether the project is still worth continuing. Her advisor wants dates.

Anthropic's bio-research plugin covers this in Skill 2, Risk Assessment and Assumption Analysis, part of its scientific-problem-selection skill. Claude is to produce a 2-page Risk Assessment Document, and page 2, the Risk Mitigation Plan, closes with Decision Points. Each one pairs a set month with the specific assumptions to evaluate then, and ends in one of three calls: Go, Pivot or Stop. The template reads:

```
- **Month X:** Evaluate [assumptions A, B] → Go/Pivot/Stop decision
- **Month Y:** Evaluate [assumptions C, D] → Go/Pivot/Stop decision
```

The student replaces X and Y with real months and names the assumptions from her own project, which gives her advisor the dates he asked for.